**Sharing plugin setup across a team, and choosing a git branch or tag**

A team that wants Claude Code plugin configuration kept at the level of a repository can use a feature added for team collaboration in Claude Code 2.0.12, named `extraKnownMarketplaces`. Pointing a git-based plugin or marketplace at a particular branch or tag came later, in Claude Code 2.0.28. The changelog calls the notation fragment syntax and gives this example:

```
owner/repo#branch
```